Error reporting in Claude Code, which sends error messages and stack traces from Claude Code's internals to a third-party error tracking service, is on only when four conditions all apply:

- You sign in with a Claude Pro, Max, or Ultra subscription.
- You run Claude Code v2.1.198 or later.
- You connect directly to the Claude API.
- Your organization does not have a zero data retention or HIPAA agreement.

If any one of them is unmet, error reporting is off.